Global, one of the inference geographies on Claude Platform on AWS, allows model inference to be routed to any data center that Anthropic operates worldwide. An inference geography is the area in which the model may run for a request. Global is charged at standard pricing, without the 1.1x multiplier of the US geography. It also applies without being requested: a call that leaves out `inference_geo` gets `global`, provided its workspace has no `default_inference_geo` configured.